**`descriptive`, `not_applicable`, `not_evaluated`, and missing entries**

The Compliance API's Security posture daily check skips any response entry with one of these three `status` values (rule S4). For `not_evaluated` there is an added effect: that run does not count for the control. A separate rule, S3, covers a stored attestation activity whose control has no entry at all in the endpoint response. Nothing can be compared, so report the control as not in the response. Do not report it as Passed (`passed`).